`external_storage.recovered` and `external_storage.failed` track the result of Anthropic's daily check on a bucket used as customer-owned storage on Claude Platform. The `failed` event means the bucket didn't pass the check. The `recovered` event means that, after Anthropic sent `external_storage.failed`, the bucket passed a check again. Nothing but the daily check starts them, and there is no test event. To receive either one, the organization needs organization webhooks, a beta feature of the Claude API, turned on.